On a years-old Windows machine, an embedded software contractor has folders in her user directory that she cannot modify, and a few she cannot even open. She expects sandbox setup to stop with an error.

It does not. The profile read grant of Anthropic Sandbox Runtime (srt), part of its alpha Windows support, makes parts of the profile readable to sandboxed commands and works around objects the user may not change. A real profile holds directories its user does not own, such as the Windows Installer cache, and directories locked down so far that their own owner is denied reading. None of them makes the grant fail or leaves it incomplete.

The grant reports what it did in its result, on the command line, and in `getWindowsProfileReadStatus()` or:

```bash
srt-win profile status
```